Which field holds the email address on a Claude Compliance API activity depends on whether sign-in had finished. Before completion, as with `sso_login_initiated`, the actor has `unauthenticated_email_address`. For a signed-in Claude Console or claude.ai user, it has `email_address` together with `user_id`; Anthropic-run processes acting for that user can take this form too. Both shapes include `ip_address` and `user_agent`. In the Activity Feed, the pre-sign-in shape has `actor.type` set to `unauthenticated_user_actor`, and the signed-in shape uses `user_actor`.